The technical lead of a small mobile game studio has heard plenty about reorganizing teams around AI coding agents, but he has eight people, a release coming up and no idea which habit to change first.

At Code w/ Claude SF 2026, Fiona Fung, Director of Engineering for Claude Code and Claude Cowork, gave one main takeaway for getting started with an AI-native engineering org: pick the noisiest workflow. By that she meant it could be the most expensive workflow, the one you might be dreading, or the one the team doesn't look forward to. Two questions follow in order. First, is it still serving its purpose? Second, if it is, can it be automated? Fung observed that obsolete processes rarely go away on their own. The lead can name the routine his team groans about most and put both questions to it.